**RAINN's Signal integration took about a month with Claude Code, correct?**

Correct. William Bondurant, CTO of RAINN (the Rape, Abuse & Incest National Network), said in Anthropic's customer Q&A: "With Claude Code, we shipped the full Signal integration in roughly 30 days." He had described integrations of that kind as previously taking months of engineering work. The result extends encrypted, anonymous access to RAINN's services through Signal Messenger. Bondurant also said that RAINN is one of the first crisis hotlines that people can reach out to directly over Signal.